Three collections sit in front of a solutions architect at a manufacturing firm: internal reports written to a company template, customer emails in free prose, and a repository of source code. All three must be cut into pieces for an assistant built on the Claude API, and he is unsure whether to treat them alike.

The chunking strategy of a RAG (Retrieval Augmented Generation) pipeline depends on the use case and on what the documents guarantee. Structure-based chunking, which splits on headers, paragraphs and sections, gives the best results when he controls formatting, as with the internal reports. Sentence-based chunking, which groups several sentences per chunk, is a good middle ground for most text documents, so it suits the emails. Size-based chunking, which cuts equal-length strings, is the most reliable fallback and works with any content type, including code, so it covers the repository.